The mandatory verification in the earnings-analysis skill's workflow (anthropics/financial-services) is a checklist that Claude must complete in full before proceeding. It confirms that today's date was written down, that an active search was made for "latest earnings" or "most recent earnings," that the release date was found and verified as within 3 months of today, that the quarter was not assumed from today's date alone, that the actual press release confirming the period was seen, and that the earnings materials were opened and read.